A document-translation company is shrinking its Terraform code and wants an encryption key configuration out of it. The key was attached to a workspace that has since been archived, and `terraform destroy` doesn't delete the configuration.

With the Anthropic Terraform provider, destroying `anthropic_external_key` deletes the key configuration only while no workspace uses the key. Archived workspaces count. Attaching a key to a workspace is one-way, so detaching it first isn't an option.

What the team can do is stop managing the key. Replace the resource block with a `removed` block that sets `lifecycle { destroy = false }`:

```hcl
removed {
  from = anthropic_external_key.main

  lifecycle {
    destroy = false
  }
}
```

Here `main` stands for the team's own resource name. Terraform stops managing the key and doesn't try to delete it.